# Lab exercise: send one tool call through a Claude Enterprise MCP tunnel

**Setup.** Work in pairs. Your organization is on the Enterprise plan, and the MCP tunnel stack is running on a Linux host under Docker Compose. An Owner has added your MCP server as a custom connector with the URL `https://docs.abc123.tunnel.anthropic.com/mcp`. One partner acts as an organization member in claude.ai. The other acts as the engineer, with a bash or zsh shell on the host.

**Why two roles.** The member produces a real tool call, and the engineer looks up the MCP server's answer in the log of `mcp-proxy`, the stack's proxy service. Verification needs both parts.

**Member**

1. Open your own connector settings in claude.ai and find the connector.
2. Click **Connect** and complete the sign-in.
3. Ask Claude to use one of the connector's tools. This request is the test traffic.
4. Tell your partner as soon as the call is made.

**Engineer**

1. Run this command no later than 2 minutes after the call:

   ```bash
   docker compose logs --since 2m mcp-proxy | grep "request completed"
   ```

2. Pick out the line whose `request_host` is the connector's hostname, here `docs.abc123.tunnel.anthropic.com`.
3. Write down the `status` on that line. It is the response from your MCP server.

**Record your result.** A `200` or `202` from the time of the request means that the tunnel works. If the call left no line or shows a different status, find where the request failed. If the tunnel has several hosts or clusters, extend the exercise by reading each log and repeating the call until every one shows a new line, unless your procedure names the install to test.